A rate remembered from earlier work is not a reliable input when auditing Claude API spend, whichever model it concerns. Each dollar amount, multiplier or published figure in the audit should trace back to a current Anthropic page. For per-model rates and multipliers, that is the Pricing page. For measured expectations and the recommendation of which model to start with, it is the Cost Optimization page. A remembered number may appear only when no better basis is available and the person requesting the audit still wants one, and it is then labeled "unverified - from memory" everywhere it appears.